**Say I mention an outside document halfway through an estate brief. I'd expect the estate-and-tax-brief skill to have Claude ask about it rather than just fold it in. True?**

True. In the estate-and-tax-brief skill from Anthropic's Claude for Financial Advisors plugin, the question of which system to trust isn't a one-time check at the start of data gathering. Anything the advisor brings up mid-gathering counts too, and the skill names a CRM note and an outside document as examples. Before that material is merged into the brief, Claude puts the same question to the advisor that it asks when two connected systems overlap, which is where the book of record lies for that household.